Mariam administers Claude Code for a game studio. She has already listed the models that developers may pick with `availableModels`, but two gaps bother her. She wants every entry on that list to mean exactly the version she wrote down, and there is one model she wants shut out regardless of what the list allows.

Claude Code has a key for each gap. `availableModelsMatch` makes each model ID entry in `availableModels` permit only the version it names. `deniedModels` blocks specific models, and it does so even when `availableModels` permits them.

Both keys work only in managed settings, meaning the settings her organization deploys. Although `availableModels` itself can go in any settings file, adding these two to the studio's shared `.claude/settings.json` or a developer's `~/.claude/settings.json` would not apply them. Mariam deploys them through managed settings.